A bond's G-spread measures it against the risk-free yield curve, so the LSEG Financial Analytics Plugin needs a curve in the bond's own currency and a value read at the bond's own maturity. That value is found by interpolating the curve at the maturity point. In step 3 of the plugin's `/analyze-bond-rv` command, the curve comes from the `interest_rate_curve` tool, called first to list and afterwards to calculate.